**Why most Windows users never see the batch script refusal**

Few Windows installs of the Python Claude Agent SDK hit the `CLIConnectionError` that rejects `.bat` and `.cmd` files, because a batch shim is the SDK's last choice. Ahead of it comes any native `claude.exe` that can be discovered, and ahead of that comes the CLI shipped with the SDK. On x64 Windows that top choice is supplied by the `claude-agent-sdk` wheel, which contains `claude.exe`. This ranking applies only when `ClaudeAgentOptions(cli_path=...)` is unset, since setting it turns discovery off.